**`file:`, `env:` and secret manager values after a rotation**

Each value source in the secrets file of Claude Code's self-hosted Agent Proxy takes effect differently once a token is rotated:

- **`file:`**: picked up without a restart.
- **`env:`, or a changed secrets file**: restart the proxy.
- **Cloud secret manager**: wait 5 minutes.

In a Kubernetes pod, the mounted file changes after a delay that can pass a minute. Before revoking the old token, check the file's time inside the proxy's container:

```bash
ls -lL /etc/agent-proxy-secrets/example-api-token
```